`phone.callee_call_log_completed` and `phone.caller_call_log_completed` are Zoom Phone webhook events that appear in the webhook migration map of the Zoom plugin's phone skill. The plugin, a partner-built Claude plugin, shows each event migrating first to a `call_history` name and then to a `call_element` name, with the callee or caller prefix kept:

```
phone.callee_call_log_completed -> phone.callee_call_history_completed -> phone.callee_call_element_completed
phone.caller_call_log_completed -> phone.caller_call_history_completed -> phone.caller_call_element_completed
```